**I've had one Claude Code session open since morning. I came back from a long break, asked a one-line question, and my usage jumped. Surely a short question is cheap?**

The length of the question isn't what drives it. Claude reads your entire conversation on every request, and each batch of tool results kicks off another request. A one-liner in an all-day session therefore draws usage for the whole history. Prompt caching softens this, since Claude Code re-reads that history at the cached token rate.

Your break may have made it worse. After a pause longer than the cache lifetime, the next request misses the cache and reprocesses the full context. Running `/clear` when you switch to unrelated work helps keep context small.